**`sandbox.credentials` and Network secrets**

`sandbox.credentials` is the Claude Code managed setting for credential masking, which lets a command sign in without ever holding the real value. Anthropic's enterprise guide to securing coding agents (November 23, 2026) says to pair it with Read deny rules that block credential files in local sessions. Network secrets serve cloud sessions: the guide tells organization Owners to store keys as Network secrets on shared environments and never as environment variables.